Scaling a binder-design run to more GPUs or longer sessions takes one edit: the budget sentence in the brief. Generators and structure predictors can work in parallel on a single machine or as jobs on a cluster because no step depends on another. The Binder Gauntlet guide (anthropics/life-sciences) reports that scores even out after a day of session time that includes interface redesign, yet cautions that whether the resulting binders are actually better is something only experiments can establish. A stronger search therefore raises the importance of the checks.